A production supervisor is training a new planner and needs to explain which scheduling requests the morning report can handle. The plant uses the `daily-production-report` skill from Anthropic's Claude for Manufacturing plugin, whose file `reschedule-scope.md` draws the line for its reschedule proposals.

Four things are out of scope: re-optimising the day, sequencing every job across every cell, balancing load across the plant, and anything presented as optimal. Four things are in scope: one or two specific moves, moving one job and tracing what that displaces, naming what still misses its date after the move, and something presented as checked, with the checks listed.

The file says the line is drawn deliberately. An optimal schedule is a constraint-optimisation problem, and it argues that a language model would return a plausible schedule that quietly violates constraints.